A private bar tutor notices that his client does the same activity in week nine as in week one. He wants a concrete picture of how the work should change as the exam approaches.

In normal mode, used when an exam is 4 or more weeks out, the study-plan skill in the Law Student plugin of Anthropic's claude-for-legal repository gives each of its three phases different work. The learning phase covers one subject per ~3-5 days, mixing outlining and reading with flashcards and a few MBE or essay questions on fresh material. The drilling phase raises the volume of MBE questions and essay practice, adds simulated conditions, and keeps all subjects in rotation. The review phase concentrates on the weakest subtopics found in `session_history`, the plan's log of completed sessions, along with full practice exams and light review of strong areas.